# Uplift, Transform and Reimagine: How `modernize-status` Judges Each Build Path

In the Code Modernization plugin for Claude Code, the order of work is preflight, assess, map, extract-rules, review (when rules are flagged for a person), and brief (which needs approval). After that comes the brief's Phase 1 command, which is one of `transform`, `uplift` or `reimagine`, followed by `verify` for what was built and then `harden`. The `modernize-status` command, which reports a system's progress, reads different files for each of the three build paths.

| Path | Output location | What status looks for |
|---|---|---|
| uplift | `modernized/$system-uplifted/` | `DELTA_CATALOG.md`, `BASELINE.md`, `PLAYBOOK.md`, and `UPLIFT_NOTES.md` in the output folder |
| transform | `modernized/$system/<module>/` | tests, and `TRANSFORMATION_NOTES.md` as the completion marker |
| reimagine | `modernized/$system-reimagined/` | per-service acceptance tests, and the `CLAUDE.md` handoff as the completion marker |

For an uplift, `UPLIFT_NOTES.md` answers two questions per unit: does it build on the target, and was the baseline reproduced? `PLAYBOOK.md` acts as a gate. Its absence means the pilot has not happened, and the fan-out must not happen either.

Transform and reimagine differ in how they signal completion. Each transformed module carries its own `TRANSFORMATION_NOTES.md`. Reimagine never writes that file, so its finished state is recognized by the `CLAUDE.md` handoff.

Completion is separate from proof. `/code-modernization:modernize-verify` writes `VERIFICATION.md`, which holds a verdict for each built module (PROVEN, PARTLY PROVEN or NOT PROVEN) and shows whether a person has signed it. A built module that lacks this file, or whose `VERIFICATION.md` is older than the module's code or tests, counts as not proven yet.